`ANTHROPIC_ENVIRONMENT_KEY` holds the environment key for a Claude Managed Agents self-hosted environment, and a webhook-woken Python worker uses its value three times: as the client's `auth_token`, and as `environment_key=` on the poller and on `handle_item`. `ANTHROPIC_ENVIRONMENT_ID` supplies `environment_id=` for those same two calls.

```python
environment_key = os.environ["ANTHROPIC_ENVIRONMENT_KEY"]
environment_id = os.environ["ANTHROPIC_ENVIRONMENT_ID"]
client = anthropic.AsyncAnthropic(auth_token=environment_key)

async def drain() -> None:
    async for work in client.beta.environments.work.poller(
        environment_id=environment_id,
        environment_key=environment_key,
        block_ms=None,
        reclaim_older_than_ms=2000,
        drain=True,
        auto_stop=False,
    ):
        await client.beta.environments.work.worker(workdir="/workspace").handle_item(
            work_id=work.id,
            environment_id=environment_id,
            session_id=work.data.id,
            environment_key=environment_key,
            work_secret=work.secret,
        )
```